**Q: I spotted something called binder-gauntlet among Anthropic's life sciences skills. What does it do?**

`binder-gauntlet` is a skill for designing and checking de novo miniprotein binders, meaning small proteins designed from scratch to bind a chosen target. Anthropic publishes it in the `anthropics/life-sciences` GitHub marketplace for Claude Code, where skills are domain-specific workflows that extend Claude's expertise. The skill contributes validation and developability checks, and these steer which designs are selected while the run is under way. Its guide, "Binder Gauntlet: design and check de novo miniprotein binders", starts from one target domain that has a public structure and ends with a shortlist of binder designs that is ready for design review.